# Headers and listener interfaces for Custom UI

In Custom UI mode, a Windows app using the Zoom Meeting SDK creates its own window and has the SDK render video inside it. The partner-built Zoom plugin in the anthropics/knowledge-work-plugins repository gives this list of required headers in its Custom UI video rendering example:

```cpp
#include <windows.h>
#include <cstdint>
#include <zoom_sdk.h>
#include <customized_ui/zoom_customized_ui.h>
#include <customized_ui/customized_ui_mgr.h>
#include <customized_ui/customized_video_container.h>
#include <customized_ui/customized_share_render.h>
#include <meeting_service_interface.h>
#include <meeting_service_components/meeting_audio_interface.h>
#include <meeting_service_components/meeting_participants_ctrl_interface.h>
```

Four of these come from the `customized_ui/` directory, and each serves a distinct part of the app. The function `CreateCustomizedUIMgr()`, which creates the Custom UI manager, comes from `zoom_customized_ui.h`. The manager's interface `ICustomizedUIMgr` and its listener `ICustomizedUIMgrEvent` come from `customized_ui_mgr.h`. For `ICustomizedVideoContainer` and the video elements placed in it, the app includes `customized_video_container.h`. Screen sharing depends on `ICustomizedShareRender`, supplied by `customized_share_render.h`.

The last two lines have a fixed order. The audio header, `meeting_audio_interface.h`, has to precede `meeting_participants_ctrl_interface.h`, and the example marks it with the comment "Before participants!".

The manager, the video container and the share render each accept an event listener through `SetEvent`. A listener is a class that implements an SDK interface so that it can receive callbacks, and each interface has virtual methods that must be implemented. By the example's count, the container's `ICustomizedVideoContainerEvent` is the largest, with 6 required methods. The manager's `ICustomizedUIMgrEvent` and the share render's `ICustomizedShareRenderEvent` require 3 apiece.